A consultant setting up a small fabrication shop learns that it keeps no written sequences of operations for its parts, and she wonders whether the combined workbook should contain a blank sheet for them. The claude-for-manufacturing plugin's consolidated dataset contract says no. The `routings` tab normally holds one row per part, revision and operation. Where no routing source exists, that tab is left out of the workbook entirely, and the report names it as missing, so the absence is a named gap. A blank tab would mislead: an empty `routings` tab would read as "this part has no operations," which is false. For her shop, the correct result is a workbook without that tab and a report stating that routing data is missing.